The model picker in the Code tab of Claude Desktop was updated in v1.13576.0 on 2026-06-16. The three headline models appeared at the top level, while older models and context-size variants moved under "More models". Each model showed a capability description, and currently-unavailable models appeared disabled instead of failing when selected. A further update in v1.14271.0 on 2026-06-18 showed restricted models as non-selectable with an explanatory badge and reflected the organization's allowed default model.